**Q: A few of our engineers still need Console API access after we migrate Claude Code to Claude Enterprise. I was told a person can only be in one org. Do they have to choose?**

They don't. A user can belong to a Claude Console organization and a Claude Enterprise organization at the same time. For the engineers who should retain Console API access, keep their identity provider (IdP) group mapped to the Console organization while also mapping them to the Enterprise organization. Adjusting Console mappings is an optional step in SCIM provisioning.

When those engineers run `/login` in Claude Code, they should pick the Claude Enterprise organization, not the Console organization or a personal account.